**I assumed "Merge when ready" in Claude Desktop meant Claude merges the PR itself. It won't even switch on for my repo. Why?**

GitHub does the merging. **Merge when ready** in the Code tab enables GitHub's own auto-merge for the pull request, so it depends on the repository permitting auto-merge. If yours doesn't, the option stays off until you enable auto-merge in the repository's settings on GitHub.

In a local, SSH, or WSL session, Desktop asks for a squash merge, except when the repository disallows squash merging or the base branch uses a merge queue. Also check authorship if you're in an SSH or WSL session: there the option works for github.com pull requests that list your account as author, and other PRs need auto-merge turned on at GitHub.